**Q: I'm new to this. I put `<new_policy>` above my document in a Claude prompt as a kind of heading. Is that all there is to it?**

You have half of it. XML tags, the angle-bracket labels that mark parts of a Claude prompt, come in pairs. The opening tag, such as `<new_policy>`, goes before the part. The closing tag goes after the part and has a slash before the name: `</new_policy>`.

```text
<new_policy>
Returns are accepted within 45 days.
</new_policy>
```

Together, the two tags show Claude where that part starts and where it ends. In a prompt that your Claude Platform app sends, give every part you label both an opening tag and a closing tag.